Having a Claude usage credit balance refill automatically below a chosen threshold is possible only on the web, since that is the only place auto-reload is offered. Purchasing credits and capping spending can be done on a phone. Subscribers to a paid Claude plan, including those who subscribed through the App Store or Play Store, can buy usage credits and set a spend limit in the Claude mobile apps wherever in-app purchases are available.